New hires at a ski resort operator get a Claude Enterprise seat in November, and the developer behind the staff portal wants to show each of them a monthly cap before anyone has configured one for them personally. Her first draft displays the company-wide number for everybody, which is wrong for some staff.

The number to show is what the Spend Limits API calls the effective spend limit: the limit that applies to a member's spend, resolved from a hierarchy of scope levels. A per-user override, when one exists, wins. Without one, the member inherits from their group (only if the organization uses group-based limits), their seat tier or the organization-wide default. The portal can read the resolved value from `GET /v1/organizations/spend_limits/effective`, using an Enterprise Admin API key with the `read:spend_limits` scope. The API serves Claude Enterprise organizations only.